The keys `height`, `gender`, `facial_hair`, `distinguishing_marks`, `voice` and `clothing` were picked by `claude-haiku-5-5`, not by the developer, when it extracted traits from a short description of a tall man with a beard. This run is part of the Claude Cookbook recipe on extracting structured JSON with tool use (April 3, 2024), written in Python. The model named the fields itself because the `print_all_characteristics` tool had an open-ended input schema, `{"type": "object", "additionalProperties": True}`.